Some Claude Messages API responses begin arriving later because two models handled the request one after the other. The first model refused before writing anything, the API then ran the request on a fallback model, and the wait for the first byte covered the refused try as well. This is the latency consideration for server-side fallback, the beta feature enabled with the `fallbacks` field.